Mei is writing an onboarding note for a teammate at a fashion-catalog copywriting service. The teammate must run Python scripts that register the company's Google Cloud bucket with Anthropic, and his shell profile still sets an ordinary API key.

Storage setup for Enterprise Frontier Safeguards (EFS, in beta) calls the Admin API with admin access, because a Console Admin API key can't save buckets or keys. Her note lists three commands, in this order:

```bash
unset ANTHROPIC_API_KEY
ant auth login --profile admin --admin
export ANTHROPIC_AUTH_TOKEN=$(ant auth print-credentials \
  --profile admin --access-token)
```

The first clears the API key, the second signs in with the `ant` CLI, and the third puts the access token in the environment. The Python SDK client then takes no arguments:

```python
import anthropic

client = anthropic.Anthropic()
```

She adds that the token is short-lived, and that a 401 means rerunning the `export` line.